A hard wall-clock ceiling per case is one of the properties a trustworthy eval runner for a Claude app needs. It measures total time spent on a test case and ignores whether the response stream still looks alive. That independence matters because a hung streaming connection can send keepalives indefinitely, which defeats any timer based on inactivity. Limiting total case time is the only reliable way to get the slot back.